**Guiding Claude with sample inputs and outputs**

To steer how Claude answers a task, a prompt can include sample inputs together with the answers wanted for them. Someone sorting tweets by sentiment might show a cheerful tweet labeled "Positive" and a sarcastic tweet labeled "Negative" alongside the tweet to be judged. Among prompt engineering techniques, supplying input/output pairs like these ranks with the most effective. The approach is called "one-shot" prompting when there is one example and "multi-shot" prompting when there are more.